`Download` on `client.Files` pairs with standard .NET streams to write a Claude Files API file to disk. In the Anthropic C# SDK (12.41.0 or later, no beta header) it returns an `HttpResponse`, whose `ReadAsStream()` supplies the body. `File.Create` opens the destination and `CopyToAsync` moves the bytes. The response is declared with `using`, and both streams are declared with `await using`.

```csharp
using System.IO;
using Anthropic;

AnthropicClient client = new();

using var download = await client.Files.Download("file_011CNha8iCJcU1wXNR6q4V8w");
await using Stream body = await download.ReadAsStream();
await using FileStream target = File.Create("output.csv");
await body.CopyToAsync(target);
```